Daniel, a student, has finished typing in the C# weather server from the Model Context Protocol (MCP) tutorial. He wants to start it and keeps looking for a web address or port number to open in his browser.

This server uses a different channel. From the project directory, it starts with one command:

```bash
dotnet run
```

After that, it listens for incoming requests on standard input/output (STDIO), the transport chosen in `Program.cs` with `.WithStdioServerTransport()`. The project needs the .NET 10 SDK or higher.

Because protocol messages travel over standard output, Daniel must never call `Console.WriteLine()` or `Console.Write()` in this server, not even to print a startup message: writing to stdout corrupts the JSON-RPC messages and breaks the server. For logging, he picks a library that writes to stderr or to files. To try the tools, he next connects the server to a host such as Claude for Desktop.